The Job Description Generator is one of the features into which the recruiting platform Braintrust integrated Claude. Anthropic's case study describes it as a Claude-powered assistant that helps Braintrust's clients quickly create compelling job postings. Its purpose is to increase the number of qualified applicants who respond to those postings.